Turning down a Claude Enterprise member's request for a bigger spend limit counts as a write, and so does granting it. The Enterprise Admin API key behind either decision therefore needs `write:spend_limits`, the scope that the Spend Limits API requires for `POST` calls. To grant the request, send `POST /v1/organizations/spend_limit_increase_requests/{id}/approve`. To refuse it, send `POST /v1/organizations/spend_limit_increase_requests/{id}/deny`. In both paths, `{id}` stands for the spend limit increase request being decided.